**How to write matchers for Claude Code hooks**

Claude Code hooks, which are shell commands that run automatically on session events, are configured as JSON in settings files. A top-level `"hooks"` object is keyed by event name. Each event holds an array of entries, and an entry pairs a `"matcher"`, which filters what triggers the hook, with an inner `"hooks"` array giving the type and command to run.

1. **Match one tool.** Use the tool's name, as in this PreToolUse entry that runs before file writes:

```json
{
  "hooks": {
    "PreToolUse": [
      {
        "matcher": "Write",
        "hooks": [
          {
            "type": "command",
            "command": "/path/to/validate-file-path.sh"
          }
        ]
      }
    ]
  }
}
```

2. **Match several tools.** Separate the names with a pipe. Anthropic's PostToolUse example uses `"Write|Edit"` so that Prettier runs on any file Claude writes or edits, whichever of the two tools made the change.

3. **Match on arguments.** A pattern can include arguments for finer control. In Anthropic's PermissionRequest example, `"Bash(npm test*)"` is paired with a validation script to auto-approve any Bash command that starts with `npm test`.

4. **Match the kind of compaction.** The PreCompact hook fires before Claude compacts the conversation context to free up space, and its matcher takes `"auto"` or `"manual"`. The first covers automatic compaction and the second covers compaction the user triggers. Anthropic's example sets `"auto"` and runs `/path/to/backup-transcript.sh`, saving the transcript before summarization drops details.

All four patterns come from Anthropic's December 11, 2025 article on configuring hooks.